**How to Get Started with Adobe CX Enterprise Coworker in Claude**

These steps cover finding the Adobe CX Enterprise Coworker plugin, adding it to Claude, and following the two usage notes on its marketplace listing.

1. **Open the listing.** Go to claude.com/marketplace/plugins/adobe-marketing-agent in the Claude marketplace. The page is titled Adobe CX Enterprise Coworker, and the tagline beneath the title reads "Drive CX Workflows".

2. **Review the tools.** Nine are listed for the plugin: `ask_aep_agent`, `core_set_sandbox`, `core_set_dataview`, `core_set_sub_org`, `core_switch_org`, `core_list_sandboxes`, `core_list_dataviews`, `core_list_orgs` and `core_list_sub_orgs`.

3. **Add the plugin.** Select "Add to Claude" on the listing. The link opens in a new tab.

4. **Write prompts in English.** Under the heading "Language Support", the listing states that AI Assistant is currently supported in English only. It warns that input in other languages may produce inconsistent or erroneous results.

5. **Check prompts for personal data.** The "Personal Data" note reads: "If you include personal data in your prompts, only add what's necessary and only if you have the right to use it." Two conditions apply together. The data must be necessary, and you must have the right to use it. Personal data that fails either condition stays out of the prompt.